Not receiving `storage_not_approved` proves nothing about whether Anthropic approved a user profile. In a Claude Platform workspace with Enterprise Frontier Safeguards (EFS) on, this 400 approval error and its two siblings might not be returned for some requests from unapproved profiles. A platform therefore shouldn't use the error to find those profiles. EFS still applies to the requests that go through, and the workspace's bucket holds their safety data.